Five deliverables make up the output of one Claude marketplace plugin for general partner teams in private capital: a one-pager on a portfolio company, a quarterly review pack for a fund, a brief on markups and markdowns, an attribution of TVPI (total value to paid-in capital) and a budget-vs-actuals comparison. All five are run against the team's Chronograph data, and the plugin that offers them is Chronograph GP.